**How to confirm a round of secret rotation in the Claude Compliance API**

After replacing secrets across a Claude Platform organization, you can check each step in the compliance activity feed, `GET /v1/compliance/activities`. Pass each type below as an `activity_types[]` value.

1. **Webhook signing secrets.** Query `platform_webhook_endpoint_secret_updated`. The previous secret was invalidated immediately at rotation, so the old value had no overlap period. Configuration edits are logged separately as `platform_webhook_endpoint_updated`, and `platform_webhook_endpoint_created` and `platform_webhook_endpoint_deleted` mark the start and end of an endpoint.

2. **OAuth app client secrets.** Expect `platform_oauth_app_client_secret_created` for the new secret, which the app can authenticate with, and `platform_oauth_app_client_secret_revoked` for the old one, which no longer authenticates the app. Changes to the app itself use `platform_oauth_app_created`, `platform_oauth_app_updated` and `platform_oauth_app_revoked`.

3. **Request-signing keys.** Registering a new key for the organization produces `platform_signing_key_created`. Rotation of an in-memory signing key produces `platform_signing_key_rotated`, and permanent deletion produces `platform_signing_key_deleted`.

4. **Vault credentials.** A vault is a workspace-scoped container for the credentials that agents use to access external tools. Adding a credential is `platform_vault_credential_created`, changing its settings is `platform_vault_credential_updated`, and retiring it is `platform_vault_credential_archived` or `platform_vault_credential_deleted`. Include the vault-level types as well, because `platform_vault_archived` means that the stored credentials were archived with the vault and `platform_vault_deleted` means that they were deleted with it. `platform_vault_created` and `platform_vault_updated` complete the set.

A page of results can hold fewer than `limit` activities while more remain, so keep paging until `has_more` is `false` before deciding that a step is missing.